An administrator in Sydney sees that a colleague's last active day on the Claude Desktop **Desktop usage** page reads as yesterday, although the colleague worked early this morning. She also can't find a column for the Code tab.

Both puzzles come from labeling on that page, which belongs to third-party (Desktop 3P) deployments in the Enterprise Admin Console. Days are in UTC, so activity early in her local morning can fall on the previous UTC date. The single exception is the times of Claude Code settings downloads, which appear in her browser's time zone. As for the missing tab, the page calls the Code tab **Claude Code**. Session and token counts under that label refer to Claude Desktop's Code tab, not to Claude Code run in a terminal or IDE.